**I keep seeing the phrase "parametric memory" in discussions about Claude. What is it, and can I trust it?**

Parametric memory is a language model's built-in knowledge, the things Claude can recall without being told or looking them up. The name comes from where it is stored: in the model's weights, also called parameters.

Nobody set out to build an encyclopedia inside the model. The facts that large language models can recite emerged as a side-effect of learning to predict text. That origin affects how far you can rely on it, because parametric memory is better at some things than others. What a model recalls this way is not always correct, so a fact that comes purely from training can be mistaken.